To save machines, a small team building a recipe app lets its agent containers land on the same Kubernetes nodes as its web servers and background jobs. The nodes can run neither gVisor nor Kata, so the team's self-hosted Claude Managed Agents sandboxes will use `runc`, the standard container runtime.

Sharing nodes is ruled out in this setup. Sandboxes under `runc` need nodes for sandboxes alone, with no other workloads. Agents' commands share the node's kernel there, and a kernel flaw can give an agent control of the node and every pod on it.

Each sandbox node gets two markings:

- the label `cma.anthropic.com/sandbox-node=true`
- the taint `cma.anthropic.com/sandbox-node=true:NoSchedule`

The taint keeps other pods off the node. The `runc` RuntimeClass then selects nodes by that label and tolerates that taint, so sandbox pods are placed on the reserved machines.